Stitching code is the ugliest part of a legacy-software porting tool. It asks Claude Opus 4.8 to rewrite a huge module in pieces, then glues the replies together, because one reply cannot hold the whole result. Nobody waits on these jobs; they run over the weekend.

Claude Opus 4.8 has two output ceilings. A synchronous Messages API call allows up to 128K output tokens. The Message Batches API allows up to 300K output tokens, a beta that requires this beta header value:

```
output-300k-2026-03-24
```

Submitting the rewrites as batch requests with that header lets a module of up to 300K output tokens arrive in one response. The higher limit belongs to batches only, so synchronous calls remain at 128K. Batch API requests are also 50% off on both input and output, which halves the base token cost of the weekend run.